Skiers open a resort's conditions app each morning, and its agent is supposed to include the regional avalanche forecast. The forecast page will not load, and the site never shows up in searches either. The agent's Claude Managed Agents environment uses `limited` networking, where the `allowed_hosts` list applies to the web tools as well. A `web_fetch` of a URL on a host that `allowed_hosts` does not match returns an error result, and `web_search` omits results from such hosts. That accounts for both symptoms.

The fix is to add the forecast site's host to the environment's `allowed_hosts`. One side effect comes with it: a host added there for the web tools is also open to the sandbox, the container where the agent's shell and file tools run. The developer should list only hosts that the sandbox may reach too.